**Q: "Agentic loop": what does that term mean in Claude Code?**

It is the Claude Code team's name for the cycle that every prompt starts. Claude gathers context, takes action, checks its work, repeats if needed, and responds. You direct each turn: once the response arrives, you manually check the result and write the next prompt.

The team's June 30, 2026 article on loops gives the example of asking Claude to create a like button. Claude reads your code, makes the edit, runs the tests, and hands back something it believes works. Checking that result and deciding on the next prompt is then your part of the loop.